A greeting-card startup offers users a "wackiness" slider wired to the model's randomness settings, and its code caps reasoning at a hand-picked number of tokens. The team is porting this to Claude Opus 4.7 so the model can also look at customers' photos.

Claude Opus 4.7 suits the photo work. It is an older, highly autonomous Opus with a 1M context window, strong on vision along with long-horizon agentic work, knowledge work and memory.

The two home-made controls don't transfer, though. On Claude Opus 4.7, and equally on Claude Opus 4.8, sampling parameters (the randomness settings) are removed, and so is `budget_tokens`, the manual thinking allowance. Adaptive thinking is the only thinking mode:

```
thinking: {type: "adaptive"}
```

The team strips out both old settings and can express the slider's value in the prompt wording instead.